**Workflow automation skills**

Workflow automation is Category 2 in Anthropic's "The Complete Guide to Building Skills for Claude." It covers multi-step processes that benefit from consistent methodology, including coordination across multiple MCP servers (servers that give Claude tool access). Four key techniques are listed: a step-by-step workflow with validation gates, templates for common structures, built-in review and improvement suggestions, and iterative refinement loops. The guide's real example is the skill-creator skill, an interactive guide for creating new skills.